**How to raise a Claude Enterprise member's spend cap for an incident (Python SDK)**

The Spend Limits API, available only to Claude Enterprise organizations, can give an incident responder room to work. You record the member's cap, raise it when the incident starts, and undo the change once the incident closes. Tie the raise to your incident management system, for instance by demanding a live incident ID to which the member is assigned.

Use an Enterprise Admin API key. Reading limits needs the `read:spend_limits` scope, and `POST` and `DELETE` calls need `write:spend_limits`.

First, look up the monthly cap and save it:

```python
client = anthropic.Anthropic()

effective_limits = client.beta.organization.spend_limits.effective.list(
    user_ids=["user_01AbCdEfGh"], period=["monthly"]
)

for effective_limit in effective_limits:
    scope = effective_limit.scope
    if scope.type == "user":
        amount = effective_limit.amount or "unlimited"
        print(f"{scope.user_id}: {effective_limit.period_to_date_spend} of {amount}")
```

A null `amount` means that the member is unlimited.

Second, write a per-user override, which is a limit set on this one member:

```python
spend_limit = client.beta.organization.spend_limits.set(
    scope={"type": "user", "user_id": "user_01AbCdEfGh"},
    amount="500000",
    period="monthly",
)

print(f"id: {spend_limit.id}")
print(f"amount: {spend_limit.amount}")
```

The `amount` is a decimal string in minor units such as cents, so `"500000"` in cents is 5,000 dollars. Both calls sit under the SDK's `client.beta` namespace.

Third, roll back when your incident system marks the incident closed. Set the cap back to the recorded value, or, if the member had no override of their own beforehand, remove the new one with `DELETE /v1/organizations/spend_limits/{spend_limit_id}`.